**Q: Since Anthropic operates Claude Models on Google Cloud (Anthropic managed), I assume I put an API key in the gateway's `auth` block?**

That assumption is wrong for this provider. On a Claude apps gateway, the `auth` block of an `anthropicGoogleCloud` upstream holds Google credentials rather than an API key. You have two options in `gateway.yaml`: leave the block empty to use Application Default Credentials, or give the path to a service account key file.

```yaml
upstreams:
  - provider: anthropicGoogleCloud
    project_id: example-prod
    workspace_id: wrkspc_01ABCDEFGHIJKLMN
    auth: {}
    # OR the path to a service account key file:
    # auth: { service_account_json: /secrets/sa.json }
```

With either choice, the identity those credentials resolve to needs `roles/claude.user` on the project, and the replicas need Claude Code v2.1.307 or later.